An online tutoring platform gives staff a browser of past Claude Managed Agents sessions, built with the Anthropic Python SDK. Moving ahead is easy, but the developer can't find a way to make the SDK's loop step back when a staff member clicks "Previous".

There is none: SDK auto-pagination for Managed Agents (beta) lists is forward-only, since the iterator follows the `next_page` cursor. Going back is a manual step, and currently only `GET /v1/sessions` supports it. Its response carries `prev_page`, an opaque cursor for the preceding page. The application reads that value and passes it as the `page` parameter of a new request:

```
GET /v1/sessions?page=<prev_page from the current response>
```

The session browser keeps `prev_page` from whichever page is on screen. On the first page the value is `null`, so the "Previous" button is disabled there.